**Reacting when the host changes chat permissions in the Zoom Video SDK for Web**

A session host can change the chat privilege, and an app built on the Zoom Video SDK for Web can update its chat interface when that happens. The setting is expressed with values such as `ChatPrivilege.NoOne`, `ChatPrivilege.EveryonePublicly` and `ChatPrivilege.All`, and it reaches the app as `payload.chatPrivilege`. The event to subscribe to for this notification is `chat-privilege-change`. This listener simply logs the privilege that the host has set:

```javascript
client.on('chat-privilege-change', (payload) => {
  console.log('Chat privilege:', payload.chatPrivilege);
});
```